**Decision guide: matching a move to a stalled competition problem**

Solver subagents in the math-olympiad plugin (Anthropic's claude-plugins-official repository on GitHub) have a reference file, solver_heuristics.md, that lists what to try once the direct approach stalls. Its advice depends on the kind of problem.

**If the problem describes a process** such as a game, a transformation or an iteration, look for an invariant, a quantity that the process preserves. Parity, a sum, or a product modulo something are the candidates named.

**If many objects are available to choose from**, take an extremal one: the largest, smallest or leftmost. Extremal choices often have properties that generic choices lack.

**If there are incidences, edges or sums over pairs**, double count, which means counting the same thing in two ways.

**If the objects can be 2-colored**, check whether the claim becomes a parity statement.

**If the problem is an inequality**, try smoothing: move two variables closer together or further apart and see whether the expression rises or falls.

**If the problem is olympiad geometry**, induction, invariants and extremal choices are often the wrong shape. The file substitutes coordinate bash (explicit algebra in coordinates), auxiliary points, power of a point, spiral similarity or rotation, inversion and angle chasing. Two directly similar triangles suggest a spiral similarity, a rotation plus scaling about a fixed point that often lies on a circle already drawn. Cyclic quadrilaterals suggest an angle chase: they give equal angles, a tangent-chord angle equals the inscribed angle, and four points are concyclic if and only if opposite angles sum to π.

**If the problem has a recurrence b_{n+1} = P(b_n)** with P a polynomial of degree ≥ 2, the terms grow doubly-exponentially and b_30 cannot be computed exactly. Work in ℤ/2^m or ℤ/p^m from the start and prove b_n ≡ r_n (mod 2^m) by induction on n.